**Self-check exercises: working with a Managed Agents session through the `ant` CLI**

Each exercise concerns `ant beta:sessions connect`, the command that attaches to an existing Claude Managed Agents session.

**1. You are typing a three-paragraph instruction in the terminal view. How do you start the second paragraph without sending the first?**
Press Alt+Enter or Ctrl+J for a new line. Enter alone sends the input as a `user.message` event.

**2. Name the events produced by Esc and by answering an approval prompt.**
Esc sends `user.interrupt` while the agent is running. An answer to an approval prompt is sent as `user.tool_confirmation`.

**3. You pressed Page Up to reread an earlier message, and the view no longer tracks new activity. Explain.**
Page Up and Page Down scroll the transcript, and scrolling up pauses following. End resumes it.

**4. A nightly script must read a session's events and post a message. Which commands belong in it?**
It should use `ant beta:sessions:events stream` and `ant beta:sessions:events send`. The terminal view of `ant beta:sessions connect` needs an interactive terminal.

**5. After you add `--web` to open the Claude Console's session viewer, the browser shows `ERR_FILE_NOT_FOUND`. Is the one-time URL spent, and what comes next?**
The URL is still unused. The latest `ant` version opens the viewer through a file in the system's temporary directory that redirects to the URL, and this error (or "File not found") appears when the browser can't access that directory. On the machine running the CLI, paste the URL into a browser within 2 minutes of its printing. If that doesn't work or the time has run out, press Ctrl+C and rerun with `--no-browser` to get a new URL to paste. If that fails as well, press Ctrl+C and rerun without `--web`.